**Run in auto mode now throws and ends with `is_error: true`. It happens when an action couldn't be checked. New behavior? Can I turn it off?**

It dates from Claude Agent SDK for TypeScript 0.3.337, which changed a run containing an action that auto mode could not check so that it ends with `is_error: true` and throws. To opt out, set:

```
CLAUDE_CODE_DISABLE_UNCHECKED_ACTIONS_ERROR=1
```

To find out which actions were involved, look at `permission_denials`. Version 0.3.337 also added `auto_mode_unchecked` to the `permission_denials` entries for actions that auto mode could not check, so you can tell them apart from other denials.